**Q: `reloadOutputStyles()` in the TypeScript Agent SDK: what comes back? Only my custom styles?**

You get both kinds. The method returns an `SDKControlReloadOutputStylesResponse`, and its `available_output_styles` field names every output style available after the reload, built-in as well as custom:

```typescript
type SDKControlReloadOutputStylesResponse = {
  available_output_styles: string[];
};
```

Each element is a plain string holding the style's name, not an object describing the style. Note the snake_case field name when you read it:

```typescript
// q is the Query object that query() returned
const response = await q.reloadOutputStyles();
console.log(response.available_output_styles);
```